**Q: Suppose the journal file in the Claude API orchestration-mode example gets corrupted, or a write fails. Do I lose the run?**

No. The journal is a local JSON file recording results from parallel subagents, and the Python code tolerates trouble in both directions. A file that can't be read or parsed loads as an empty dict:

```python
def _load_journal() -> dict:
    try:
        with open(JOURNAL_PATH) as file:
            return json.load(file) or {}
    except (OSError, json.JSONDecodeError):
        return {}
```

With an empty journal, lookups miss and the subtasks are simply computed. On the write side, an `OSError` is caught and logged to stderr as `[journal] write failed: ...`, and the function still returns the result the subagent just produced.